**Briefing for plant IT: clock findings from Claude for Manufacturing**

Claude for Manufacturing is a reference plugin from Anthropic that joins a plant's systems and exports into one dataset. During setup, its `onboarding` skill records the timezone that users declare for each system and then compares one shared event, such as a work order completion, across two systems. A difference between the converted timestamps is a skew.

*Why a request may reach IT.* The skill's time-configuration reference holds that a real clock drift on a machine or server is worth surfacing to the plant's IT. It also explains why the measured skew is kept even when a user disputes it: bending the measurement to fit the user's assertion "throws away the only signal there is."

*What the message looks like.* Claude is instructed to describe a disputed skew plainly and without argument. In the reference's sample message, an MES export reads one hour ahead of NetSuite on the same work order completion. The message tells the user that both declarations were recorded exactly as given, that the skew has been flagged so anything correlating the two systems will describe the alignment as unverified, and that it is "Worth having IT check the MES server clock."

*What is held up in the meantime.* Setup is not held up, because onboarding does not stop over time-configuration gaps. The reference assigns the stopping to whichever skill would otherwise produce a wrong answer. The stakes are illustrated by `root-cause-capa`, which aligns sensor, inspection, production and maintenance data on one timeline. According to the reference, misaligned clocks lead it to a spurious correlation and an investigation closed on the wrong cause.